Six tools, all prefixed `shiphero_`, come with the plugin that links Claude to a ShipHero account. Three have `schema` in their names: `shiphero_schema_search`, `shiphero_schema_describe` and `shiphero_schema_validate`. Two end in `execute`: `shiphero_query_execute` and `shiphero_mutation_execute`. The remaining one is `shiphero_mcp_instructions`. Together they make up the tool list of ShipHero MCP in the Claude marketplace on claude.com.